**Sending back a server-side fallback turn**

Server-side fallback (Claude API, beta) marks each handover between models with a `fallback` content block. The rules for editing the assistant turn before sending it back matter in one case: a refusal partway through a stream, which leaves other blocks in front of the last `fallback` block. Two groups are always safe to keep. One is `text` blocks, wherever they sit. The other is every block that follows the last `fallback` block.